Elena Luneva, Chief Product Officer of the recruiting platform Braintrust, argued in Anthropic's case study that "AI is actually making things more human." In her account, AI removes the fluff, the box-checking and the vanilla questions, so recruiters can focus on finding the right person for the job. She also claimed, "With LLMs or AIs, there's no bias from past experiences, so you get built-in diversity by seeing previously unseen candidates." LLMs are large language models.